**Self-test: availability and data handling for Claude strict tool use**

Strict tool use is the Messages API feature, switched on by `strict: true` in a tool definition, that makes Claude's tool inputs follow a JSON Schema. Mark each statement true or false, then read the answer.

**1. Only one of the two Google Cloud offerings has strict tool use.**
False. Claude Models on Google Cloud supports it in both the Anthropic managed and Google managed forms. Microsoft Foundry, Claude Platform on AWS, Amazon Bedrock, Amazon Bedrock (bedrock-runtime) and the Claude API offer it as well.

**2. Under zero data retention, nothing from a strict request is kept.**
False. The eligibility is qualified. Prompts and Claude's outputs go unstored, but the JSON schema is cached for up to 24 hours since last use, and Covered Models are subject to restrictions.

**3. Prompts and responses can sometimes be retained after the API response.**
True. Ordinarily they are not kept past the response. Retention can still occur when a model's own data retention requirements apply, or when it is needed to comply with law or combat misuse.

**4. Protected health information (PHI) is acceptable inside a `pattern` regular expression.**
False. A `pattern` is part of the tool's `input_schema`, and PHI must stay out of it, just as it must stay out of `const` values, `enum` values and property names.

**5. A strict request that involves PHI should carry it in prompts and responses only.**
True. Message content is where HIPAA safeguards protect PHI, and the tool schema is never the place for it.